**Using your own tools in a shared conversation**

Aiko, an account executive, has connectors set up on her claude.ai account. In a Slack message with two colleagues and Claude, she keeps copying material out of those tools by hand and pasting it in so Claude can see it.

Claude Tag may save her that step. In a group DM, a Slack direct message among several people, Claude can use the connectors on a person's claude.ai account for a task that person asks for. Two conditions apply: personal connectors in channels must be turned on for the organization, and the person must allow the use first.

If her organization has the setting on, Aiko asks `@Claude` for the task herself and allows Claude to use her connectors. Only her own requests use them. When one of her colleagues asks Claude for something in the same group DM, that request does not use Aiko's connectors.